**"Action list": an example Claude skill**

"Action list" is an example of a well-scoped skill in Claude Academy's AI Fluency for Scientists (beta) course, where a skill means written instructions that Claude opens when a job matches. Its instructions are short:

```
From these meeting notes, list each action, its owner and its due date. Write "unassigned" rather than guess.
```

The result is verifiable because you were in the room and can tell what is missing.